# The orchestrate example data: a mock maintainer workflow

Claude Managed Agents is Anthropic's hosted runtime for stateful, tool-using agents. A developer defines an agent and a sandboxed environment once, then runs them in sessions that persist files, tool state and conversation across turns. The anthropics/claude-cookbooks repository holds tutorials for it, and one of them, `CMA_orchestrate_issue_to_pr.py`, has an agent take an issue all the way to a merged pull request (PR).

The material for that exercise lives in `managed_agents/example_data/orchestrate`. The directory is a self-contained mock of a maintainer's workflow. The cookbook zips it and hands the archive to the agent.

Two of its files supply the issue and the tooling around it.

The first is `gh-mock`, a bash script that stands in for the `gh` command-line tool. It fakes the subcommands relevant to this workflow, and its state persists in a directory named `.gh-state/`.

The second is `issue_42.json`, a mock bug report about Unicode handling. Its example is a title, `Café Culture`, that turns into `caf-culture`, with the accented letter lost. The report is vague enough that the agent cannot work from the issue text alone and has to read code.

Together they set the terms of the task: `issue_42.json` gives the agent a symptom to investigate, and `gh-mock` gives it faked `gh` subcommands with stored state in place of the real ones.